**Code review: answering parallel tool calls when one runs for minutes (Claude API, JSON message content)**

The pull request under review changes a reporting agent's tool loop. Claude can put several `tool_use` blocks in a single response, which is called parallel tool use, and some of those calls can be async. An async call is one that the application answers immediately with a running result (a `tool_result` with `status: "running"`) and completes later with a late result. The feature requires a model that supports async tools.

In the test case, one response calls two custom tools: `rebuild_index` (`toolu_01`, about 5 minutes) and `get_row_count` (`toolu_02`, instant). The draft replies with this content:

```json
[
  {
    "type": "tool_result",
    "tool_use_id": "toolu_01",
    "content": "Started job 7.",
    "status": "running",
    "is_error": false
  }
]
```

**Comment 1.** The result for `toolu_02` is missing. Making one call async doesn't change the usual rule: the response's other calls are answered in the same message.

**Comment 2.** Remove `is_error`. A block can't carry both `status` and `is_error`, whatever their values.

**Comment 3.** The `content` of a running result should say that the work is still running.

**Comment 4.** Any request whose `messages` hold a running or late result needs the wait tool in `tools`, even after every call has ended. Declare `{ "type": "wait_20261101", "name": "wait" }` from the first request, since adding it later changes `tools` and affects prompt caching and preserved thinking.

The corrected content:

```json
[
  {
    "type": "tool_result",
    "tool_use_id": "toolu_01",
    "content": "Started job 7. The rebuild is still running.",
    "status": "running"
  },
  {
    "type": "tool_result",
    "tool_use_id": "toolu_02",
    "content": "48210 rows"
  }
]
```

The second block has no `status`, so it is a final result and that call accepts no late results.